Raw text that Claude should be able to cite goes into a Messages API request as a string, accompanied by two labels describing it. The string is the value of `data`, while `"type": "text"` and `"media_type": "text/plain"` identify it as plain text. A Python example with a two-sentence document:

```python
"source": {
    "type": "text",
    "media_type": "text/plain",
    "data": "The grass is green. The sky is blue.",
},
```

These three keys together form the `source` object of a `document` content block in the Claude API, and with citations enabled on that block Claude can cite the text it holds.